To see individual Claude API requests from a Ruby application in an observability platform, a developer needs a span for each outgoing request. The Anthropic Ruby SDK emits exactly that, one span per request sent, whenever the application registers a tracer provider. The standard behind this behavior is OpenTelemetry, and the SDK feature is called OpenTelemetry tracing.